**Q: `OIDC discovery failed (HTTP 404)` in Claude Desktop, gateway SSO with Okta. I pasted the URL ending in `/.well-known/openid-configuration` as the issuer. What's wrong?**

That URL is the metadata URI, and the `issuer` value needs the issuer base URL instead. In Claude Desktop on third-party (3P) with an LLM gateway, `OIDC discovery failed (HTTP 404)` or `(HTTP 405)` means `issuer` isn't the base URL. Pasting the metadata URI is the most common cause, because it doubles the path.

Remove the `/.well-known/openid-configuration` suffix. For Okta, `issuer` should look like this:

```
https://YOUR_ORG.okta.com
```

With a different identity provider, use that provider's equivalent issuer base URL, again without the suffix.